LiteLLM's `/v1/messages` route is one way to avoid timeouts during long thinking when calling Claude through the LiteLLM gateway. The trouble comes from the gateway's OpenAI-format routes, such as `/chat/completions`, which drop the empty events that the Claude API sends to hold a stream open while Claude thinks. Apps that never show thinking summaries are exposed too. A client that stays on an OpenAI-format route can raise its timeout as an alternative.